**If every Google token says `iss: https://accounts.google.com`, how is Anthropic supposed to distinguish my staging Cloud Function from my production GKE pods?**

Federation rules do that job. In Workload Identity Federation for the Claude API, the issuer identifies who signed the token, and the single issuer `https://accounts.google.com` covers Cloud Run, Compute Engine (GCE), Cloud Functions, App Engine and GKE with Workload Identity. Register it once.

Then write separate federation rules that match each workload's Google service account by its `sub` and `email` claims. One rule for staging and another for production also lets you revoke either without affecting the other.

One GKE setup differs. Pods that use the cluster's own OIDC issuer with a projected `serviceAccountToken` volume rely on a cluster-specific issuer instead of `accounts.google.com`.